**`listSubagents()`, `getSubagentMessages()` and `includeSystemMessages`**

`listSubagents()` and `getSubagentMessages()` were added in version 0.2.89 of the Claude Agent SDK for TypeScript. The two functions retrieve subagent conversation history from sessions. That version also gave `getSessionMessages()` a new option, `includeSystemMessages`, which optionally adds system messages to the session history that the function returns.